`--lock-to-account` is the `claude self-hosted-runner` flag that limits a Claude Code runner to one person's sessions, identified by the email address used at claude.ai. Leave it off and the runner can take sessions that other people start, and it runs them with your access to the machine. Harden the deployment before letting a runner serve those sessions. The runner is the process that executes cloud sessions for a self-hosted environment, a feature in public beta on Team and Enterprise plans.